Telling "the API answered with an error" apart from "the request never got through" is a matter of exception type when using the Anthropic Java SDK. If the Claude API returns an error response, the thrown exception extends `AnthropicServiceException`. A connection failure is another way for a request to fail. The exceptions in both situations are unchecked, so a method that calls the SDK compiles without a `throws` clause or a `catch` block. To handle failed requests of either kind in one place, catch the type that they have in common, `AnthropicException`.